**Q: I'm new to Zoom development and trying to plan the work. What's the smallest set of steps to get a real Zoom meeting running inside my web app's own UI?**

The Zoom plugin, a partner-built plugin in anthropics/knowledge-work-plugins, lays out five steps in its "Custom Meeting UI (Web)" guide, which uses Zoom Meeting SDK Component View:

1. Create a backend signature endpoint.
2. In the browser, create one `ZoomMtgEmbedded` client instance.
3. Initialize that client with a real DOM container.
4. Join using the backend-generated signature plus the meeting credentials.
5. Handle join and init errors explicitly in UI state.

The first step is backend work, and the join in step four depends on the signature it produces. Step two calls for a single client instance.